Before approving a new internal reporting tool, an engineering lead at a logistics firm asks her team which versions of Zoom's interfaces their reference material was written against, and how mature each one is.

The team uses `build-zoom-rest-api-app`, a skill in the partner-built Zoom plugin for Claude found in anthropics/knowledge-work-plugins. Near its end, the skill states its basis: "Based on Zoom REST API v2 (current) and GraphQL v3 (beta)".

The two interfaces carry different labels. Zoom REST API v2 is the one the skill calls current. Zoom GraphQL v3, which the skill presents as an alternative query API, is the one it calls beta. The paths differ as well: GraphQL lives at the single endpoint `/v3/graphql`, not under `/v2/`. The lead can record both versions in her review, with the skill's beta label beside GraphQL.